**Does a directory connector run on a different backend from a custom one?**

I always assumed that getting listed moves you onto separate infrastructure, and that URL-added connectors run on something else.

**Answer:** That isn't the case. Directory connectors and custom connectors in Claude run on the same infrastructure. They differ in how the MCP (Model Context Protocol) server reaches people. A custom connector is added by a user or an organization Owner who enters its URL, with no review by Anthropic. A directory connector is published after Anthropic approves it, so people find it in Claude. Anthropic's comparison "Directory connectors vs custom connectors" explains when to offer both.